Automatic context compaction in the Anthropic Python SDK replaces a long conversation history with a short summary once token usage passes a threshold. A Claude Cookbook tutorial published November 24, 2025 measured its effect on a customer service agent that processed 5 support tickets. The baseline run, with no compaction, used 208,838 total tokens, of which 204,416 were input. The run with compaction enabled compacted 2 times and used 86,446 total tokens, of which 82,171 were input. The saving was 122,392 tokens, or 58.6%. The tutorial required SDK version 0.74.1 or later and recommends server-side compaction for Opus 4.6.